**Q: `ce-user-management-2026-07-13`: keep it or drop it?**

Either works. That `anthropic-beta` value belonged to the Admin API's user-management endpoints for Claude Enterprise (claude.ai) organizations, which handle members, invites, groups, and custom roles. Those endpoints came out of beta on August 19, 2026.

From then on, group and custom-role requests no longer needed this line:

```
anthropic-beta: ce-user-management-2026-07-13
```

Requests that went on sending it were accepted unchanged, so existing scripts had no forced edit and new ones can omit it. Note that when the Admin API reached the SDKs and the `ant` CLI on August 26, 2026, these Claude Enterprise user-management endpoints remained curl-only.